Lucía works on a web front end whose design tokens live in a neighboring folder. When her approval script lets Claude look at a token file, she wants that whole folder to join the places Claude Code works in, without doing it by hand.

Claude Code handles this with permission update entries, which a `PermissionRequest` hook returns in the `updatedPermissions` array of its `decision` when `behavior` is `"allow"`. The type `addDirectories` adds working directories, and `removeDirectories` removes them. Both take two fields: `directories`, an array of path strings, and `destination`, which chooses where the change is saved.

```json
{
  "type": "addDirectories",
  "directories": ["/Users/lucia/design-tokens"],
  "destination": "session"
}
```

With `session`, no settings file is written. To take the folder away again, her hook returns an entry with `"type": "removeDirectories"` and the path in `directories`.